The plugin-settings parsing reference in the plugin-dev toolkit shows how the markdown body of a `.claude/plugin-name.local.md` file can serve as a prompt fed back to Claude. The script extracts the body and emits JSON in which `"decision"` is `"block"` and `"reason"` is the body text. The reference marks one point as important: `jq -n --arg` is the safer way to construct that JSON when it contains user content, compared with concatenating strings in `echo`.

```bash
PROMPT=$(awk '/^---$/{i++; next} i>=2' "$FILE")

# Safe JSON construction
jq -n --arg prompt "$PROMPT" '{
  "decision": "block",
  "reason": $prompt
}'
```